A machine learning engineer keeps her training code on a GPU server in the lab. She likes working with Claude on her laptop, so each morning she copies the repository down, makes changes, and copies it back, only to find that the scripts depend on hardware her laptop lacks.

An SSH session in the **Code** tab of the Claude Desktop app removes the copying. In an SSH session, Claude Code runs on the remote machine while the desktop app on her laptop remains the interface. This arrangement suits codebases that live on cloud VMs, in dev containers, or on servers with specific hardware or dependencies. Before sending her first message, she uses the environment selector, the control that decides where Claude runs, to pick an SSH connection to the lab server rather than her own computer.